A token for a former tester can still be valid in your app after you've taken away that person's place in testing, and it might remain usable up to its expiry. This is expected in the Sign in with Claude beta: deleting an email address from an OAuth app's **Test users** list carries no guarantee that the tokens your app already holds for them stop working at once.